**"Confirm Integration Surface" in the Contact Center Web runbook**

"Confirm Integration Surface" is the first step of the Contact Center Web 5-Minute Preflight Runbook, part of the partner-built Zoom plugin in Anthropic's knowledge-work-plugins repository. It asks the developer to confirm the channel target and the integration mode for Web, and it notes that the Zoom Contact Center app path and the web embed path have different lifecycle rules. Where mobile SDKs are involved, it adds a check of the native service lifecycle and the order in which listeners are registered.